**Our organization has zero data retention. I assumed I must always set `enabled = false` before removing a Claude Tag channel in Terraform. Is that still the order?**

Skip that step in your case. Zero data retention is a restricted compliance configuration, and under one the Claude Tag API (beta, Claude Enterprise organizations only) refuses Terraform requests that set up a channel, attach a Bundle, or change a setting. `enabled` is a setting, so an attempt to change it is among the refused requests.

Removal is still permitted. Under a restricted compliance configuration the API removes a channel even while Claude is on in it, so leave `enabled` unchanged and go on to the removal.